The dependency check for an Agent Skill has two halves, and both should be done before the Skill is shared. First, the required packages are listed in the Skill's instructions in `SKILL.md`, its main file. Second, the author verifies that those packages are available, using the code execution tool documentation. The second half matters because Skills run in a code execution environment whose limits depend on the platform: claude.ai can install from npm and PyPI, whereas the Claude API offers neither network access nor runtime package installation.